**A finished plugin scan with no verdict versus a scan with no result**

Two outcomes look alike in the Claude Enterprise Plugins API. A scan that finished without a verdict reads `unknown`, and its status is `completed`. A scan for which no result can be reported has the status `errored` and a `null` verdict, as does one still `processing`. Finished scans can also read `pass` (nothing found), `fail` (a finding that blocks use), or `warn` (a non-blocking finding, or a failed scan allowed in claude.ai). The verdict is stored in `content_scan.assessment` and the progress in `content_scan.status`.